**Q: No student info given, scope already set. What does k12-lesson-differentiation do?**

It applies UDL (Universal Design for Learning) defaults and says so. Anthropic's k12-lesson-differentiation skill has a pre-generation question tied to rule R8, its scope/defaults rule. When that question hasn't been asked because the scope was already specified, and the teacher has mentioned no learner needs, Claude is told to add one sentence to its first response: "No specific learner needs were provided — I've applied UDL defaults (sentence supports and vocabulary across all tiers). Share any ELL levels, IEP goals, or specific student data and I'll adjust." Both conditions must hold for this line to appear: no needs mentioned, and no R8 question asked.